**Headers `anthropic-version` and `x-api-key`**

`anthropic-version` and `x-api-key` are the two request headers listed for the Claude API's List Compliance Role Permissions endpoint, `GET /v1/compliance/organizations/{org_uuid}/roles/{role_id}/permissions`. Each one takes a string. `x-api-key` is marked optional, whereas `anthropic-version` carries no such marking. The endpoint's curl example sets the version header this way:

```bash
-H 'anthropic-version: 2026-10-21'
```